**I was browsing the Claude marketplace and the name What If the Steward Built This made me curious. I'm guessing the idea is to pick one trusted person or vendor and let them own everything important. Is that roughly it?**

No, the stated aim runs the other way. The marketplace listing for What If the Steward Built This, a plugin by Lex from SigmaStudioz, describes an approach in three parts: build on what only the team has, guard the core, and make the work outlive "any one person, vendor or copy." That last part rules out resting everything on a single owner or supplier. The listing also says that the plugin's review covers a runbook a second person has performed and a fallback for every single point of failure.